**Q: My MCP client needs to talk to both new stdio servers and old ones that still expect `initialize`. What should it send first?**

Send `server/discover`. Under the Model Context Protocol specification 2026-07-28, a stdio client that supports both modern versions (which carry metadata on each request) and a legacy version (which requires an `initialize` handshake) SHOULD probe with `server/discover` before any other request. Put your preferred modern protocol version in the probe's `_meta`. The reply tells you which era the server belongs to. A `DiscoverResult` or a recognized modern JSON-RPC error means the server is modern, while any other error or a timeout means it is legacy and the client should run `initialize`.